A student upgrades a Python package in his notebook so that he can try a multi-agent fact-check, yet the version check still reports the old release as too old.

He is setting up Claude Code dynamic workflows through the Claude Agent SDK for Python. They require Claude Code CLI v2.1.154 or later, and `claude-agent-sdk` 0.2.90 and up bundle a compatible CLI, so one install covers the requirement:

```
pip install -U "claude-agent-sdk>=0.2.90"
```

His symptom comes from the notebook kernel, which had already imported an older version before the upgrade. After upgrading the SDK in such a kernel, he must restart it so that Python picks up the new one. He can then confirm the version:

```python
import claude_agent_sdk
print(f"claude-agent-sdk {claude_agent_sdk.__version__}")
```